New to the team that maintains a library's book-recommendation agent, a junior engineer is asked to "set up something that tells us how fast the agent is." The agent uses the Claude API. He has timed a few conversations with a stopwatch app, and he would rather learn from working code than from a description.

A hands-on example exists in the Claude Cookbook, at this address:

https://platform.claude.com/cookbook/latency-optimization-latency-optimization

The notebook is titled "latency optimization on the Claude API," and it can be run. It builds a latency eval, meaning a test of how long responses take, for a sample agent. From there it applies one technique at a time and checks that output quality stays above a threshold. He can follow it step by step and use it as a model for the eval that his own agent needs.